The finance lead at a museum digitization project asks why the bill for the expensive model swings from week to week in an agent that combines two Claude models. The developer needs to say what drives that line.

The answer depends on which Claude Platform strategy the agent follows. In an advisor pairing, a smaller model (the executor) runs the loop and consults the frontier model for plans and corrections. Frontier cost therefore scales with how often the executor gets stuck, so the number to track is consultations per task. In an orchestrator pairing, the frontier model runs the loop itself: it plans, dispatches the bulk work and synthesizes what comes back. There, frontier cost scales with how hard the pieces are to coordinate. A week of confusing catalog records would push up an advisor's cost, while tightly interlinked collections would push up an orchestrator's.